Changing your workspace or organization settings won't delete request and response copies that were already kept. Such copies may accumulate in workspaces set to retain data, in your own bucket or in Anthropic-managed storage. Reading one requires either a flag from Anthropic asking for your review or a connected **Safety Case and Transcript storage** setting. On Claude Platform on AWS, this behavior follows from getting access to Enterprise Frontier Safeguards (EFS), which is in beta.